# Pull request: stop treating every 404 as "deleted"

**Summary.** Our Compliance API client for Claude Enterprise marked a project as deleted whenever Get project details returned 404. This change corrects that for projects in the new projects experience (`is_coordinated: true`), which hold remote sessions instead of chats.

**Handling the Delete project response**

- 200: the project is gone and the client skips verification. The API no longer returns the deleted content, and the stored content is then erased, except for content that the delete can leave. A session that was running stops.
- 403: organization settings refused the delete.
- 409: sessions block the delete, and nothing was deleted.
- Timeout, 429, or 5xx: the client moves to partial-delete and retry handling. It does not repeat a call whose response carries `x-should-retry: false`.

**Verification.** When the last delete call did not return 200, the client calls Get project details. The key for that call must have the read scope, `read:compliance_user_data`, and must cover the organization that the project belongs to. The delete scope is granted separately, so the client checks its configuration for the read scope as well.

**New outcomes**

| Get project details result | Recorded state |
| --- | --- |
| Project returned | Not deleted yet |
| 404, and a read such as List projects returned the project just before the delete | Usually gone |
| 403 | Unknown |
| 404 without that earlier read | Unknown |

To make the second row reachable, the client now calls List projects immediately before deleting and records whether the project appeared.

**For reviewers.** The state is named "usually gone" on purpose. Even with the earlier read, a 404 is weaker evidence than a 200 from the delete itself.